An analyst at a publishing house is designing a database table to store each workspace's limits every night, and she needs to know which columns to create before any data arrives.

The shape comes from the response of List Workspace Rate Limits (`GET /v1/organizations/workspaces/{workspace_id}/rate_limits`), a beta endpoint of the Claude API. The top-level object has `next_page`, the paging cursor, and `data`, an array of `BetaWorkspaceRateLimit` entries with one entry per rate-limit group. Every entry has six fields:

- `type`, always `"workspace_rate_limit"`
- `group`, the rate-limit group the entry's limits apply to
- `limits`, the array of limiter values for that group
- `models`, an array of model names or `null`
- `rate_limit_id`, the `id` of the organization's RateLimit entry
- `workspace_id`, the workspace the entry applies to

By default only groups with at least one workspace-level override get an entry. With `include_inherited=true`, each visible group that has organization-level limits gets one.